**Timeline of Phase 2 in the asset-comps skill**

This sequence traces what the asset-comps skill, kept in Anthropic's anthropics/life-sciences GitHub repository, tells Claude to do from the start of its Research phase to the end.

**Entry.** The phase applies when `current_phase == "research"`. Detailed information is to be gathered on every competitor, scaled by threat level from exhaustive at Level 1 to minimal at Level 4.

**Dispatch.** Where a subagent tool is available, Claude is to use it, launching multiple subagents together if the tooling permits. How the work is organized is left open: by threat level, category, data source or another fitting arrangement. With no such tool, Claude does the research and writes the same files itself.

**Briefing.** Every subagent receives the text of `references/00-research-standards.md`, the real competitor list instead of placeholders, the sources to use and the profile of the subject asset, which is the asset that competitors are compared with. One subagent researches the subject asset itself.

**Writing.** Findings are saved as markdown in `<workdir>/waypoints/`, with names like `research-level1-[target].md`. A closing `## Anomalies` section in each file holds the `anomaly_flags`, and PDFs worth downloading are listed.

**Checkpoint and handoff.** Claude checks in with the user before Phase 3. When the user continues, `waypoints/progress.json` is set to `current_phase="synthesis"` with any gaps noted, and remaining gaps do not override the user's answer. An unattended run remains in `"research"` only while budget is left and either Level 1 is below 100% coverage or Level 2 is below 90%.

**Early exit.** Reaching the budget in SKILL.md cuts the sequence short on any run. Claude is to stop, record under `gaps` each competitor still short of its level, show the summary and proceed to synthesis without waiting, since the skill values a map with stated gaps above research with no map.